**Fresh data is always better, right? I'm planning to turn off the cache for every web fetch Claude makes.**

Don't make that the blanket setting. In the Claude Messages API, the web fetch tool's optional boolean `use_cache` says whether cached content is used, and setting it to `false` bypasses the cache and fetches fresh content. It should be `false` in only two situations: the user has explicitly asked for fresh content, or the source being fetched changes rapidly. The parameter exists on `web_fetch_20260309` and `web_fetch_20260318`, so the `type` in your `tools` entry has to be one of those. For a request that does meet one of the two conditions:

```json
{
  "type": "web_fetch_20260309",
  "name": "web_fetch",
  "use_cache": false
}
```